**Two industry adaptations compared: real estate and healthcare data packs**

The datapack-builder skill, part of the investment-banking plugin in Anthropic's financial-services GitHub repository, builds data packs: standardized Excel workbooks of a company's financial data, prepared for investment committee review. It names the key metrics to capture for several industries, and two of its lists are compared here.

| | Real estate and hospitality | Healthcare and services |
|---|---|---|
| Counts, shown as plain numbers | Rooms, square footage | Locations, visits |
| Money, shown as currency | ADR, RevPAR, NOI | Revenue per visit |
| Rates, shown as percentages | Occupancy, cap rates | Payor mix, same-store growth |

The full real estate and hospitality list covers properties, rooms and square footage; occupancy rates; ADR (Average Daily Rate); RevPAR (Revenue per Available Room); NOI (Net Operating Income); cap rates; and the FF&E reserve. The healthcare and services list covers locations or facilities, providers or employees, patients or visits, revenue per visit, payor mix and same-store growth. Patients and visits are labelled volume metrics.

Both lists sort their metrics into the same three formats. The real estate list marks three metrics as currency, while the healthcare list marks one. ADR needs attention because its name contains the word "Rate", yet the skill assigns it currency format rather than percentage format. Cap rates and occupancy rates, by contrast, are percentages. Each list also pairs a count with a per-unit dollar figure: rooms carry no $ sign while RevPAR does, and visits carry no $ sign while revenue per visit does.